**A mentor's answer: "Can I add a `timeout` field to the Claude bash tool?"**

*Question.* A new engineer is building an assistant that installs packages and runs test suites. She wants Claude to choose a time limit per command and proposes adding an `input_schema` with a `timeout` property to the bash tool definition.

*Answer.* The project suits the tool. Environment setup such as package installation and configuration, and development work such as builds, tests and developer tools, are typical bash tool jobs, alongside file management, scripted automation and the processing of files, datasets and analysis scripts. The proposed field, however, can't be added.

The bash tool is schema-less from the developer's side. Its schema is built into Claude's model, it can't be modified, and the request doesn't supply an `input_schema`. A definition needs two fields: `type`, for which the current version is `bash_20250124`, and `name`, which must be `bash`. With the Anthropic Python SDK, the whole request looks like this:

```python
client = anthropic.Anthropic()

response = client.messages.create(
    model="claude-opus-5-6",
    max_tokens=1024,
    tools=[{"type": "bash_20250124", "name": "bash"}],
    messages=[
        {"role": "user", "content": "Run the unit tests and summarize any failures."}
    ],
)
```

The built-in schema gives Claude two input fields. `command` carries the bash command, as in `{"command": "ls -la *.py"}`, and it is required except when Claude uses `restart`. The `restart` field is optional, and `true` asks for a new bash session.

A time limit belongs in the engineer's own code. Her application runs the commands and owns the shell process, the timeout and the safety checks, so it can enforce a limit without any change to the tool definition.